`app/api/stream/[id]/route.ts` is the route in Anthropic's Deal Desk workshop that bridges a Claude Managed Agents session's events to the UI. It combines `sessions.events.list` with `sessions.events.stream` and emits SSE (server-sent events). Several related pieces are already provided: `lib/sse.ts` (the SSE encoder, dedup and error bridge), `lib/chat.ts` (the reducer from events to chat messages), per-thread event streams, and a route that lists sub-agent threads with `threads.list`.